**`safeTopic` and storage paths in the Zoom plugin**

`safeTopic` is the variable that the S3 and GCS (Google Cloud Storage) upload examples in the partner-built Zoom plugin (anthropics/knowledge-work-plugins) build from the meeting topic. Every character other than an ASCII letter or digit becomes an underscore, and the result is cut to 50 characters so that it can serve in a filename. Both Recording Download Pipeline examples then use the same path pattern, which the S3 version calls `key`:

```javascript
const safeTopic = topic.replace(/[^a-zA-Z0-9]/g, '_').substring(0, 50);
const key = `recordings/${meetingUuid}/${safeTopic}_${file.file_type}.${file.file_extension}`;
```